Around $165,000 at API pricing is the cost Anthropic attached to one large AI code migration, covering 5.9 billion uncached input tokens plus 690 million output tokens. The project was the port of Bun from Zig to Rust. A second project in Anthropic's July 2026 Claude Code migration guide took 27 million tokens for its main portion; that was Mike Krieger's move of a Python codebase to TypeScript.